An organization may use customer-managed encryption keys (CMEK) or zero data retention (ZDR) for Claude Code and still be unable to save written comments when attesting to security controls on the Security posture page in claude.ai. Neither one overrides a data-handling setting that blocks comments. Anthropic stores the attestation's fields regardless, along with any comment that did get saved. One setting under which comments usually cannot be saved is a HIPAA-ready Enterprise plan.